**I set `max_tokens=16000`, so my long Claude tool loop can't produce more than that in total, right?**

Not so. In the Messages API, `max_tokens` applies to each request, so it doesn't bound the whole loop. A task with many tool calls also involves interleaved thinking, where a model such as Claude Opus 5.6 can reason again after each tool result. It's on by default as part of adaptive thinking, so include it when you set output limits or estimate cost.

Each round of thinking is billed as output, and then as input for the rest of the turn. An estimate that assumes one round at the start can therefore come in low. To give Claude a target for the turn as a whole, use a task budget.